Drawing a blank on a present for someone not well known, such as an in-law, can ease when the shopper is pushed to consider that person from a new angle. Answering questions is one way to get that push. In a conversation with Claude, the shopper names the person, explains being stuck, and requests an interview about them. Claude then asks questions, and the answers can bring a good gift idea to the surface.